Four follow-up offers close a finished campaign brief: going deeper into any part of it, drafting specific content pieces from the calendar, creating a competitive analysis to inform the messaging, or adjusting the plan for a different budget or timeline. Claude is instructed to put these to the user as a question after delivering the whole brief with clear headings and formatting. The instruction comes from the campaign-plan skill, run with `/campaign-plan`, in the marketing plugin of Anthropic's anthropics/knowledge-work-plugins repository.